Tomás looks after the build machines at a small game studio. He keeps a clone of the main repository on a large data disk and left a link to it where the Claude Code runner works. A developer now reports that a cloud session won't start and shows `This runner couldn’t use a folder on its machine`.

The studio uses a Claude Code self-hosted environment, in public beta on Team and Enterprise plans, where runners are the processes inside the studio's network that execute cloud sessions. For this error, the first step is to open the runner's log and check the `[runner:error]` lines.

If the folder in question is a link to the clone, as it is on Tomás's machine, the remedy is to name the clone with the runner's `--repository-folder` flag.